**Q: I pass `flatten_asm` the path to my ASM file and it writes the CSV itself, right?**

No, both file steps happen outside the function. `flatten_asm`, from the flattening guide of the instrument-data-to-allotrope skill in the bio-research plugin of anthropics/knowledge-work-plugins, takes ASM JSON that is already parsed and returns a pandas DataFrame with one row per measurement. The guide's usage pattern wraps the call in a load step and a write step:

```python
with open("asm_output.json") as f:
    asm = json.load(f)

df = flatten_asm(asm, "cell-counting")
df.to_csv("flattened_output.csv", index=False)
```

First `json.load` parses the ASM file. The parsed object then goes to `flatten_asm` along with the technique type, which is `"cell-counting"` in this example. Finally `df.to_csv` writes the table to `flattened_output.csv`, with `index=False` passed as an argument.